Dev, an IT administrator at a furniture retailer, receives a complaint from the support team: the AI agent that joined them writes vague answers about orders and sometimes gets details wrong. He looks into it and finds that the human staff can open the order system, while the agent was never given access.

Claude Academy's course "Building Effective Human-Agent Teams" describes this pattern. Every teammate on a human-agent team needs the right tools for the job, and that includes agents. An agent without access does thin work, guesses, or makes mistakes.

The course lists tools among the five things to check before agents enter a team's work. Dev can go through each job assigned to the agent, note which tools a teammate needs to do that job, and compare the list with what the agent can actually reach.